# Deployment checklist: a Claude Agent SDK reviewer on a schedule

Use these checks before scheduling the Claude Cookbook's Python repository reviewer, an agent limited to the `Read`, `Glob` and `Grep` tools.

**Choose a narrow job user.** The `allowed_tools` grant confines `Read` to the repository path, and reads still follow the file access of the user running the job. Run the deployment under a user that can reach only what the review needs.

**Pass `service_dir`.** The service directory holds the env and session files. The reviewer's PreToolUse hook, `deny_reads_outside_repo`, already denies reads of it. The companion script adds an independent second layer inside the options builder `review_options`:

```python
if service_dir is not None:
    options.disallowed_tools = [f"Read(/{service_dir}/**)"]
```

The rule exists only when the parameter is supplied. The notebook version of the recipe calls `review_options` without it.

**Protect the log.** The session has no shell and no network tool, which helps against prompt injection: content the reviewer reads has nowhere to go except the reply. The reply is therefore what you check, and `review.log` gets the same handling as the repository under review.

**Flatten findings before logging.** Findings are free text and land in a log that other tools grep. Send each field through `clip()`:

```python
TEXT_LOG_CHARS = 400

def clip(text: Any) -> str:
    printable = "".join(char if char.isprintable() else " " for char in str(text))
    flat = " ".join(printable.split())
    return flat if len(flat) <= TEXT_LOG_CHARS else flat[:TEXT_LOG_CHARS] + "..."
```

Unprintable characters become spaces, whitespace collapses, and text longer than 400 characters is cut and marked with a trailing `...`.